# Five Assumptions to Drop When Replacing Claude Opus 5.5 with Claude Opus 5.6

**"The settings carry over, so only the model string changes."** Claude Opus 5.6 does accept the thinking, effort and tool choice settings of Claude Opus 5.5, and its ID is `claude-opus-5-6`. On a cloud platform, however, the platform's own model ID and setup need checking first, and other parts of a request can still break.

**"An effort level means a fixed amount of thinking."** The two models have the same five effort levels, and both default to `medium`. A given level produces a different amount of thinking on each model. Begin at `medium` and try several levels on your own tasks.

**"A schema that Claude Opus 5.5 accepts is safe."** In structured outputs and strict tool use, Claude Opus 5.6 answers with a 400 error for most keywords outside JSON Schema. `nullable` is one such keyword. Remove or replace these keywords even though the older model let them through.

**"Asking for fast mode is harmless."** A Claude Opus 5.6 request that sets `speed: "fast"` returns an error if fast mode isn't available for it. Check availability ahead of the switch and update the requests that carry the setting.

**"Reasoning travels with the conversation."** Claude Opus 5.5 comes closer to this: its thinking blocks carry over to several other models and have no tie to an account. Blocks written by Claude Opus 5.6 don't carry over to other models, and they work only in the account that produced them or a linked one. The API drops them in every other case.